Step 6 of Task 2 (Financial Modeling) in the initiating-coverage skill is the balance sheet build. The skill belongs to the equity-research plugin in Anthropic's anthropics/financial-services GitHub repository, and at this step it tells Claude to create a full balance sheet with 35-45 line items. The template it supplies runs nine columns wide: four years of actual results, labeled 2021A through 2024A, and five years of estimates, labeled 2025E through 2029E. Balance Sheet is one of the six essential tabs in the Excel model that Task 2 produces.